# Worked example: the Python Claude Agent SDK on an ARM64 Windows laptop

Priya wants an autonomous agent that reads her code, locates bugs and repairs them without her stepping in. The Claude Agent SDK is built for this kind of agent and offers both Python and TypeScript. She picks Python and works in PowerShell on an ARM64 Windows laptop.

She creates a virtual environment and tries to activate it:

```powershell
py -m venv .venv
.venv\Scripts\Activate.ps1
```

PowerShell blocks `Activate.ps1` with an execution policy error. She runs the policy command first, activates again and installs the package:

```powershell
Set-ExecutionPolicy -Scope Process RemoteSigned
.venv\Scripts\Activate.ps1
pip install claude-agent-sdk
```

On her machine pip installs the SDK's source distribution and not a platform wheel. ARM64 Windows is a case where that happens, and the consequence is that no Claude Code binary is bundled with the install. Priya installs Claude Code natively, and the Python SDK finds it on her `PATH`.

Authentication is the remaining step. She gets an API key from the Claude Console and sets it in the PowerShell session that will run the agent:

```powershell
$env:ANTHROPIC_API_KEY = "your-api-key"
```

A colleague on macOS or Linux would write `export ANTHROPIC_API_KEY=your-api-key` for the same purpose. With the package, the binary and the key in place, Priya is ready to write `agent.py`.